**`error.details.error_code` in Update Claude Code Managed Settings Configuration**

`error.details.error_code` is the response body field where Update Claude Code Managed Settings Configuration, a beta Claude API endpoint for Claude Enterprise organizations, names a specific error. Its values include `cmek_key_disabled` (HTTP 400), `sandbox_egress_restricted` (HTTP 403) and `request_body_timeout` (HTTP 400). With `request_body_timeout`, the request body did not finish arriving in time and nothing was done; the fix is a smaller body or a faster connection. The endpoint can also return the general HTTP errors of the Claude API.